# Worked Example: A Protocol That Comes Out Short

Consider a hypothetical run of the clinical-trial-protocol skill from the anthropics/healthcare GitHub repository. A protocol writer has finished Steps 2, 3 and 4, which produce the text of a clinical trial protocol in three files. Step 5 now joins those files into `waypoints/protocol_complete.md`.

Suppose the join runs without error, but the new file is much smaller than expected. The Step 5 quality checks give two yardsticks: 500KB-2MB is the typical size, and roughly 5,000-15,000 lines is the appropriate length. This file falls below both.

The rest of the checklist narrows the problem. The three section files exist and are readable, and `protocol_complete.md` was created, so those items pass. The next items require all 12 section headers and no truncation or missing sections. In this run the header `# 12. REFERENCES` is absent, so verification has found an issue.

For this situation the instructions tell Claude to display a warning that begins "Protocol concatenation completed but verification found issues." The warning says that the file was created but may be incomplete, asks the writer to manually verify that all 12 sections are present, and lists the issues detected. Two checklist items also remain to be verified before finalizing: correctly updated metadata and a final summary that displays all information.

Had the join itself failed, the response would have differed. Claude would be told to show the error "Unable to concatenate protocol sections," include the error details, and ask the writer to check that `waypoints/02_protocol_foundation.md`, `waypoints/03_protocol_intervention.md` and `waypoints/04_protocol_operations.md` exist and are readable.